On May 6, 2026, between 04:05PM and 04:35PM, Ivan Nardini of Google Cloud held a thirty-minute slot at Anthropic's developer conference in San Francisco, USA. That conference, whose keynotes, demos, and conversations with the teams behind Claude were recorded for replay, was Code w/ Claude 2026 San Francisco. Nardini's session there was titled "Building with Claude on Google Cloud."